A business development rep named Tobias has forty target companies and one free afternoon. He knows their names, but he cannot tell which person to approach at each one or whether this month is a sensible time to reach out.

The D&B Hoovers connector in the Claude marketplace is described for this kind of question. According to its listing, it combines company and contact intelligence with buyer intent, website activity, trigger events, news and contextual business insights. The listing says that with this data Claude "can help users understand who to engage, when to engage, and why now." Those three questions are the ones Tobias is stuck on. With the connector added to Claude, he can ask about his target companies and draw on company records, contacts and signals together.